Before a product review, the lead engineer of a podcast show-notes generator wants to time two prompt variants and see which one returns notes sooner. Her plan is to run a few hundred transcripts through both and look at the bill afterward.

Every timed request against the Claude API is billed like any other call, so the comparison spends real API money. She can estimate the amount before anything runs. Her application's logs record token counts in each call's `usage` object, and where logs are missing, the request-building code shows roughly how much each call sends and receives. Multiplying those counts by the number of planned requests and by current Claude API pricing gives an expected cost. A figure marked "estimated" is acceptable as a first answer. With that number she can approve the spend, choose the cheapest run that still answers her question, or decline and work from estimates.